# Troubleshooting: a long build or test run doesn't finish in a Claude Code cloud session

This entry applies to Claude Code cloud sessions in Anthropic-hosted environments.

**Symptom: Claude stops waiting after about 2 minutes.**
The environment imposes no command timeout itself, so the defaults of Claude Code's Bash tool are in force. A foreground command gets 2 minutes by default, and Claude can ask for up to 10 minutes. To raise the timeouts for the environment's sessions, add `BASH_DEFAULT_TIMEOUT_MS` and `BASH_MAX_TIMEOUT_MS` to its environment variables. Both are expressed in milliseconds. This value makes 10 minutes the default:

```
BASH_DEFAULT_TIMEOUT_MS=600000
```

**Symptom: the command timed out but is still running.**
Reaching the timeout doesn't necessarily end a command, since Claude Code can move it to the background, where it can carry on.

**Symptom: a command that was moved to the background got stopped later.**
A moved command can run only until Claude Code stops it at its background time limit. To lengthen that limit, set `BASH_DEFAULT_TIMEOUT_MS` above `1800000` milliseconds. The same setting also lengthens the foreground default, so Claude will wait longer on foreground commands too.

**Symptom: the job dies no matter how high the timeouts are.**
Consider memory. Anthropic-hosted sessions have approximate ceilings of 4 vCPUs, 16 GB of RAM, and 30 GB of disk, figures that may change over time. The VM may stop a task that needs significantly more memory, and large build jobs and memory-intensive tests are typical cases. The two timeout variables govern time, so raising them does not address a memory shortage.